# Support reply: "We use Claude through Microsoft Foundry. Are message threads open to us?"

Thanks for writing. Yes, you can use message threads on Microsoft Foundry. A thread lets the server hold your conversation for a short time, so after the first request your agent sends just the new messages plus the `id` of the previous response.

Foundry is one of four platforms with the feature. The others are the Claude API, Claude Platform on AWS and Claude Models on Google Cloud (Anthropic managed). Status and model support match across them, so your Foundry deployment, like one on the Anthropic-managed Google Cloud offering, gets the same beta and the same supported models as the Claude API.

Here is what to confirm before you build:

- **Which API you call.** On all four platforms the Messages API is the only one listed for threads. Message Batches and token counting don't support `thread`. To count tokens, count the full conversation with `system` and `tools`.
- **The beta header.** Include `message-threads-2026-08-12` on your thread requests. It is required because the feature is in beta.
- **HIPAA.** Requests to `/v1/messages` with `thread` have the HIPAA status "Not eligible". Any workload that must meet HIPAA requirements can't be built on threads, and organizations with HIPAA readiness enabled aren't supported.
- **Zero data retention.** Thread requests aren't eligible for it either, though using them doesn't affect your use of other features that are.

Threads don't change pricing or rate limits.